Setting up a ski resort's trail-conditions bot, a developer browses Claude model IDs for Amazon Bedrock's `bedrock-runtime` endpoint and sees IDs beginning with `global`, `us`, `au` or `jp`. It isn't obvious whether the prefix matters, so the developer nearly picks one at random.

The prefix selects the endpoint type, and Bedrock has two. `global` is the global endpoint, which routes requests dynamically for maximum availability. Every other prefix is a regional endpoint, which guarantees data routing through specific geographic regions and is named for its geography: `au` stands for Australia and `jp` for Japan. So `global.anthropic.claude-opus-4-6-v1` reaches Claude Opus 4.6 through the global endpoint, and `us.anthropic.claude-opus-4-6-v1` through a regional one. Models differ in which endpoint types they offer, so the developer should check the chosen model's row in the API model IDs table first.